**Conversation history after leaving the Enterprise Admin Console**

Claude Desktop's history, once a device has moved from the Enterprise Admin Console to a managed profile, doesn't list the conversations that were created under the console's configuration. Those conversations stay on the device. A managed profile is a macOS configuration profile, a Windows registry policy, or the Linux `/etc/claude-desktop/managed-settings.json` file. To let users import the unlisted conversations, set `claudeAiImport` with `enabled` set to `true` in the profile.